**What could actually go wrong from sending a cease-and-desist letter, according to the ip-legal plugin?**

The pre-delivery gate of the cease-desist skill, a warning displayed before the draft is shown or saved in Anthropic's claude-for-legal ip-legal plugin, first says that the text is a draft for attorney review and not a letter to send. It then names three consequences.

Sending can trigger a declaratory judgment action in a jurisdiction of the recipient's choosing, and a well-funded recipient can use the letter as an invitation to pick a hostile forum. Overbroad or bad-faith assertions can be used against the sender through §43(a)(1)(B) claims, Rule 11 sanctions, and attorneys' fees under the Lanham Act / Copyright Act. Lastly, the letter starts a dispute that may not settle cheaply.